**Project retrospective: the tunnel request we didn't need, and the one we did**

*Background.* Our team built a support app on the Messages API and a research agent on Claude Managed Agents. Both use Model Context Protocol (MCP) servers: a product catalog server and an internal knowledge base server. An MCP tunnel gives Claude a path to a private MCP server, and our first plan put both servers behind one.

*What we got wrong.* Nobody asked the first question, which is whether Claude can already reach the server over the internet. The catalog server had a public endpoint all along. A server in that position should be connected directly, with no tunnel.

*The correction.* We dropped the tunnel from the catalog plan. The support app now reaches that server through the Messages API MCP connector, and the research agent uses the Claude Managed Agents MCP connector.

*What we got right.* The knowledge base server is private and can't be given a public endpoint, yet Claude has to search it. MCP tunnels are meant for this case, so that part of the plan stayed.

*What we overlooked.* We assumed that we could start on the tunnel immediately. On Claude Platform, MCP tunnels are in research preview, and a developer must request access to the preview first. We submitted that request and moved it to the top of the schedule.

*Changes to our process.*

1. Check internet reachability for each MCP server before discussing a tunnel.
2. Route reachable servers through the connector that matches the product.
3. List the research preview access request as a dependency for any tunnel on Claude Platform.